"Zoom out" and "Focus on [layer]" are the two presets that the concept-map template in the Playground plugin's playground skill has Claude add when it pre-populates a map for a codebase or domain. "Zoom out" hides internal nodes and shows only the top-level ones. "Focus on [layer]" highlights the nodes in one area of the map.